**Weighing search spend against recurring agent cost**

A retail agent handling 10,000 conversations monthly would see its token cost go from roughly $1,350 USD to roughly $470 USD under the configuration Anthropic found on tau2-bench retail, counting the agent's tokens alone. Finding that configuration, Claude Sonnet 5 at `low` effort replacing Claude Opus 5 at default effort, had a price in two parts: $228 USD of tokens consumed by the search itself and $179 USD of evaluation runs. Both amounts belong to the first September 6, 2026, search with the `hillclimb` command in the Claude API skill.